# The order of cost levers on Claude Platform

A cost lever is a setting or design change that alters what a Claude API workload costs. Anthropic recommends trying the levers in this sequence:

1. Prompt caching
2. The 1-hour cache duration
3. Input trimming
4. Tool search
5. Data files through code execution
6. The Batch API
7. A prompt audit against the current model
8. A model upgrade
9. Lower effort
10. Re-running failures at higher effort
11. Asking for shorter answers
12. Raising `max_tokens`
13. An advisor
14. An orchestrator
15. Fast mode

Prompt caching, which reuses repeated context across requests, comes first. Anthropic's tests showed a research agent's cost falling by a factor of 4.8 to 7.2 and a small triage agent's by 83% to 86%. Quality was unchanged and responses were faster. The Batch API also leaves quality alone: it takes 50% off, and results arrive within 24 hours.

The last three entries are narrower. The advisor strategy, which adds a second model as an advisor, produced no saving. On a coding benchmark it cost about 2.1 times the model alone and made about 1.4 extra calls per attempt, for a small gain that may be chance. On chart reading it lowered quality.

An orchestrator is a model that hands subtasks to subagents, up to 25 at a time. On work larger than one context window, subagents on the next model down cost about a third less than the orchestrator's model alone at its default effort, with no measurable quality loss. For routine work, measure before adopting it.

Fast mode buys speed. It charges twice the standard token prices for up to 2.5x higher output tokens per second, and quality is unaffected.